**Finding downloads of survey responses in the Compliance API**

When an organization admin saves an in-app survey's responses as a CSV file, the download leaves an entry in the Claude Compliance API activity feed. That entry says which survey was exported, through a tagged ID like "srvy_01HX..." in `survey_id`, and how many submitted responses went into the file, through the number in `response_count`. Its type is `claude_survey_responses_exported`, and the `activity_types[]` query parameter narrows the feed to it:

```
GET /v1/compliance/activities?activity_types[]=claude_survey_responses_exported
```